**Decision guide: fetch, flag or exclude in Brand Voice triage**

After scoring brand material, the discover-brand skill in Tribe AI's Brand Voice plugin for Claude Cowork decides what to do with each item. The ranked score used below is a weighted sum of five factor scores multiplied by a category trust weight. Deep fetch is the stage where material is fully retrieved and analyzed, and it covers the top 5-15 sources.

**Include in deep fetch when:**
- The ranked score is above 0.5.
- The item is AUTHORITATIVE (official, approved brand documentation), whatever its score.
- It is needed so that each category has at least one source, if one is available. This rule overrides the score threshold.
- It is needed so that each platform has at least one source, if one is available.

**Flag for review when:**
- It carries conflicting information.
- It is STALE (outdated and superseded) but teams may still be referencing it.
- It has high specificity but low authority.

**Exclude when:**
- The ranked score is below 0.1.
- It is clearly irrelevant, for example when "brand" appears in a product name rather than in brand guidelines.
- It duplicates content already captured from another platform.

Two made-up items from the skill's ranking reference, scored under default weights, show how the rules play out. A recent AUTHORITATIVE guidelines document has recency 1.0, explicitness 1.0, authority 1.0, specificity 0.7 and consistency 0.7. With trust weight 1.0 it scores 0.925 and qualifies on both score and category. A recent CONVERSATIONAL Gong call transcript has 1.0, 0.2, 0.4, 0.7 and 0.4 on the same factors. With trust weight 0.6 it scores 0.345, which is under the 0.5 inclusion threshold and over the 0.1 exclusion floor, so its score alone neither includes nor excludes it.